"It's a newer model, so it must already be told how many tokens are left," reasons an engineer choosing Claude Opus 4.5 or later for a game-localization agent that translates dialogue files for hours. That assumption is wrong.

Context awareness tags, which the Claude API injects to report the total and remaining context window, go to exactly two models: Claude Sonnet 4.5 and Claude Haiku 4.5. No other model receives them, whichever Opus version the engineer picks. The tags are also not something a developer sends by hand. The feature for giving a model an explicit budget is task budgets. Two conditions apply: task budgets are in beta, and they work only on models that support them. The engineer should therefore check that the chosen model supports task budgets before designing the localization agent around one.